An engineer at a hotel booking company is puzzled about how a general language model could answer a question like "where is my order?" when it has never seen that customer's record. StubHub's setup, described in Anthropic's case study, shows one way to close the gap. At the live event marketplace, Claude connects to internal systems through a RAG pipeline. RAG stands for Retrieval-Augmented Generation: relevant information is retrieved and supplied to the model to inform its answer. StubHub's pipeline pulls three kinds of material, namely real-time knowledge base data, customer details and order context. With those inputs, StubHub's Claude-powered assistant can work on a specific customer's order and on policy questions. The engineer's equivalent task is to identify which of his company's systems hold those three kinds of information.